# Questions that the JSON validation report answers about a mod

In Claude Code, a mod is a plugin whose code registers event handlers. `claude plugin validate` with `--json` (v2.1.259 or later) writes one JSON object to stdout, and several of its fields help when inspecting a mod.

```bash
claude plugin validate ./first-mod --json
```

**Did it pass, and what was checked?** `success` matches the exit code's verdict, `target` is the resolved path, and `strict` says whether warnings counted as errors. `manifest` has the manifest's own result, or `null` for a run without one.

**Which files had findings?** `contents` holds results for files with an error, warning or note. Each names its `file` and carries `errors`, `warnings` and `notes` arrays.

**Do hooks that can refuse an action have a `.catch` handler?** `gatingHooks`, under `contents`, reports this for hooks such as a `tool.call` hook. Each item gives `module`, `pattern`, `hook` and `hasCatch`. It requires v2.1.290 or later.

**What code loads?** Also under `contents`, `modules` has one item per hooks module, with fields such as `hooks` and `uses`. It is `null` when it's unknown which code loads. `wasm` gives the WebAssembly that each hooks module compiles. Both need v2.1.326 or later.

**What does the plugin supply?** The top-level `provides` field (v2.1.326 or later) lists components by kind, or is `null` when the run can't list them.

**Which hosts might it reach?** `hosts` (v2.1.328 or later) has `named` hosts plus `unread` parts of the plugin that could reach others, and is `null` when the run can't list them. The list isn't exhaustive, because a plugin can reach unlisted hosts.